**Design note: the meeting format of the MCP Financial Services Interest Group**

**Context.** The Financial Services Interest Group (FSIG) is an Interest Group in the Model Context Protocol (MCP) community. Its initial charter carried the date 2026-06-25. A clarification of problem-first scope, existing-solution discovery and Working Group-led escalation was proposed on 2026-11-20, subject to approval by the Core Maintainers.

**Purpose of a meeting.** FSIG meets as an open industry forum. Participants share the problems they have in common, compare experience with what MCP already offers, and get help finding relevant Working Groups (WGs) and ways to contribute.

**Cadence.** The starting point is monthly, with each meeting lasting no more than 60 minutes. This is an initial setting. Three signals may lead the Facilitators, the group's leaders, to revisit it in favor of more frequent meetings: topics that keep recurring, interest that is sustained, and the volume of agenda items being proposed.

**Agenda.** There are no fixed time allocations. The community drives a lightweight agenda, which may draw on these recurring prompts:

- introductions and ways to get involved
- shared problems
- existing approaches using MCP primitives
- relevant WG and Interest Group work
- follow-ups

**Discussion style.** Conversation stays free-flowing. When detailed technical work arises, the Facilitators help direct it to WGs. This matches the group's scope: FSIG may discuss and recommend potential solutions and may collaborate with relevant WGs on prototypes, but independent ownership of standards-track protocol changes lies outside its remit.